**For the running summaries in the Zoom plugin's RTMS OpenAI example, I assume each call only sends what was said since the last one?**

No, each call sends the full transcript collected so far. The OpenAI/GPT summarization example in the Zoom plugin (anthropics/knowledge-work-plugins) runs a `setInterval` timer at `5 * 60 * 1000` ms, which is every 5 minutes. If the `transcripts` array of collected RTMS segments is empty, it skips the call with `if (transcripts.length === 0) return;`. Otherwise it joins every segment into `fullTranscript` and passes that as the user message to `openai.chat.completions.create` with `model: "gpt-4"`. The system message reads: "Summarize this meeting transcript. Include key points, decisions, and action items." The result is logged from `summary.choices[0].message.content`.